Adaptive thinking is what Claude Opus 5 and Claude Sonnet 5 run when a Claude API request omits the `thinking` parameter. It is on by default on Claude Sonnet 5.5 as well. On Opus 5, sending `thinking: {type: "adaptive"}` gives the same result as leaving the parameter out. Opus 5 supports the full effort ladder through `max`, and it never returns raw thinking tokens.